**Does the spend shown in Claude Code match what the gateway enforces?**

Yes. A developer using a Claude apps gateway sees the gateway's estimated spend, and that very number decides whether they are blocked. It remains an estimate in USD, so billing should be reconciled against the provider's usage reporting. The percentage and the warnings reach Claude Code through responses: whenever a `/v1/messages` call succeeds for a developer with a cap, the gateway attaches the `anthropic-ratelimit-unified-*` headers that carry them.